**Reaching the 5.6 models through different clouds**

A logistics software vendor deploys its route-planning product in whichever cloud each customer already uses. One customer is on AWS, another on Google Cloud, and a third on Microsoft's platform. The lead developer worries that adopting a newer Claude model will leave some deployments behind.

Claude Opus 5.6 (`claude-opus-5-6` on the Claude API) and Claude Sonnet 5.6 (`claude-sonnet-5-6`) share the same list of platforms:

- the Claude API
- Amazon Bedrock (`bedrock-runtime`)
- Claude Platform on AWS
- Claude Models on Google Cloud (Anthropic managed)
- Claude Models on Google Cloud (Google managed)
- Claude in Microsoft Foundry

All three customers can therefore reach either model. For Claude Opus 5.6 there is one check to make first: it requires 30-day data retention unless the organization is eligible for zero data retention, and cloud platform users should confirm that they meet this requirement.